A developer whose `DELETE /v1/files/{file_id}` request to Claude Models on Google Cloud (Anthropic managed) comes back with status 403 should compare the caller's permissions with the one that the route demands, here `files.delete`. Google Cloud returns HTTP 403 to callers who lack a route's permission. There is a single permission to look for per route, it belongs to the `claude.googleapis.com` service, and the system that enforces it is Google Cloud IAM (identity and access management).